**Half our services stream and half don't. Can both use the same refusal handling?**

*We have a streamed chat endpoint and a backend job that waits for the full Claude API message.*

Both can use server-side fallback, the beta feature that retries a request on another model when a safety classifier refuses it. The `fallbacks` field works on streaming and non-streaming requests alike, on supported models such as `claude-opus-5-5` with the `server-side-fallback-2026-07-01` beta.

Streams have a few caveats. The tool runner works with fallbacks without streaming, but a stream can fail after a fallback. Because `max_tokens` limits each attempt's own output, a stream's total output can exceed it. If your backend job uses batch processing, that's a separate case: batch processing doesn't accept `fallbacks`.